"Lay the groundwork" is the opening part of AI Fluency for Scientists (beta), a Claude Academy course for life scientists. Its advice concerns the moment before you give an AI your work: develop a plan for how you will collaborate with the AI, and decide what data you feel comfortable sharing with it. Learners finish this part with an understanding of different approaches to collaborating with AI and with their own rules for what they want to share.